It is late on a Friday, and Dana, the only engineer at a property-management startup, wants to retire one stored credential from her terminal without writing a program. She has an API key and the two IDs on screen.

A single curl command against the Claude API does it. The beta Archive a Credential endpoint archives a credential stored in a vault. Dana sets `VAULT_ID` to the vault that contains the credential, `CREDENTIAL_ID` to the credential itself, and `ANTHROPIC_API_KEY` to her key, then runs:

```bash
curl https://api.anthropic.com/v1/vaults/$VAULT_ID/credentials/$CREDENTIAL_ID/archive \
    -X POST \
    -H 'Content-Length: 0' \
    -H 'anthropic-version: 2026-10-21' \
    -H 'anthropic-beta: managed-agents-2026-04-01' \
    -H "Authorization: Bearer $ANTHROPIC_API_KEY"
```

The key travels as a bearer token in the `Authorization` header. A 200 response carries the credential object as JSON.